A hematologist wants to test a treatment that carries more danger than the usual therapy, in patients with a serious illness, and needs the protocol to explain why that is defensible. The clinical-trial-protocol skill in Anthropic's anthropics/healthcare repository addresses this in the Risk-Benefit Balance part of protocol Section 2.3, which has a target of about 20 lines.

There the skill has Claude do four things. It weighs the identified risks against the potential benefits. It compares them with the risks of standard care or of no treatment. Where risks are higher, it justifies them by greater potential benefit or by the seriousness of the disease. It also includes an ethical justification statement. According to the skill's README, the result is a preliminary protocol that does not constitute official FDA or IRB determination or approval.